**Translating a skills snippet into C#. I assumed the field names are snake_case in every Claude SDK. Wrong?**

Wrong for C#, and for several other languages too. In the C# and Go SDKs, the skill fields for Claude Managed Agents (beta) are capitalized: the array is `Skills`, its entries use `Type`, `SkillID`, and `Version`, and the optional label set at skill creation is `DisplayName`.

Java and PHP change fewer names. Both write `display_name` as `displayName`, but they disagree on the skill identifier: `skill_id` becomes `skillId` in Java and `skillID` in PHP. Watch the capitalization of that last letter when moving code between the two. Python code keeps names like `skills`, `type`, `skill_id`, and `version` in their lowercase, underscore form.